Westlaw primary law, Practical Law guidance, KeyCite and a user's own documents are the grounding for a system that Anthropic's article "Claude for the legal industry" calls fiduciary-grade. The article says it covers drafting, research, review and validation end to end, across all major practice areas, with transparent and verifiable outputs. That system is CoCounsel Legal, and Claude reaches it through the Thomson Reuters MCP connector.